**Client authentication for a confidential client in connector sign-up**

Client authentication is how a developer's authorization server proves that it acts as the developer's OAuth app. In sign-up with Claude from a connector, which is in beta, it applies when the OAuth app in the Claude Console is a confidential client. The server can use a method such as a client secret, or client assertions from AWS, Google Cloud, or Kubernetes. The developer sets up client authentication so that it accepts the authorization server too.